**Q: Someone told me Linked billing went GA and the beta header is gone. True?**

That's mistaken. Linked billing on the Claude API is in beta, and its header value is `user-profiles-billing-2026-10-01`. You don't need it everywhere, though: only requests that send `billing_policy` require it, and your other calls can go without.

The beta status also covers the layer underneath. Linked billing apps run on Claude Platform OAuth, which Anthropic classifies as a Beta Service, meaning prerelease software. Its endpoints, parameters, and behavior can change during the beta, and it might not be suitable for production use. Plan for integration code that you may need to revise, and weigh that warning before putting paying customers on it.